**Reviewing a PR that creates Claude user profiles. Which keys are top level and which are nested?**

**Answer:** In a `POST /v1/user_profiles` body on the Claude API, facts about the end customer go inside the optional `external_user_details` object. Its fields include `entity_type`, `country`, `reference_id`, `onboarded_at`, `account_status` and `email_hash`. The `metadata` object sits beside it at the top level:

```json
{
  "external_user_details": {
    "entity_type": "individual",
    "country": "ES",
    "reference_id": "user-4821",
    "onboarded_at": "2026-03-15T10:00:00Z",
    "account_status": "active",
    "email_hash": "8fac453d04351152e705c17d1ce2a0f079400e2a0edf662e97d803427fd608c9"
  },
  "metadata": {
    "plan": "pro"
  }
}
```

Flag the PR if `country` appears at the top level or `metadata` appears inside `external_user_details`. None of this is mandatory: an empty `{}` body and this fuller one both return the user profile with its `uprof_` ID.